**Beginner question. I created a session in Claude Managed Agents and sent it a message, but where does the answer come out?**

It arrives as events. The primary way to receive agent output in real time is to stream the session's events:

```
GET /v1/sessions/{id}/events/stream
```

Prefer the SDK's `sessions.events.stream()` for that live feed and `sessions.events.list()` for fetching events over writing your own HTTP code. Hand-rolled readers have a known trap: Python's `httpx.Timeout(n)` and `requests` `timeout=(c, r)` are per-chunk read timeouts, so a trickling connection can block indefinitely.

The stream also has no replay. Each time you connect or reconnect, open the stream, fetch the event list, dedupe by event ID, and then carry on.